**Q: One of our old champions may have switched employers. How would the Common Room contact-research skill spot that, and what does it look at next?**

For a contact already in Common Room, the `jobChangeDate` and `previousCompany` properties show a job change, and `currentCompany` carries the new company's `domain`. If the person was a champion, the skill has Claude check the new company. When it is in Common Room, Claude uses `commonroom_list_objects` to see its owner, customer status and any open opportunity. Otherwise it looks in Prospector, querying `ProspectorCompany` with `groupWebsite` `eq` the domain. Claude then rates the new company's fit against your company context, meaning what your company sells and who it sells to.